Changing many customer, vendor, item or tax entries can be done with one request to Claude instead of editing each entry separately. Three operations are available for these four record types: adding new ones, updating existing ones and deleting them. The Claude marketplace listing for the Zoho Books plugin describes this ability as the way to keep Zoho Books records current.